Carrying decades of embedded expertise across technology generations is one aim of legacy system migration. One route is for Claude to read through runbooks, code comments and existing documentation and build knowledge bases from them. Another is interactive sessions with experts, which yield training materials, architectural diagrams and technical documentation. Anthropic's financial services guide to building autonomous AI agents groups both under documentation and knowledge preservation.